**`toolChoice.mode` in MCP sampling**

`toolChoice.mode` is a field of the `toolChoice` param in a `sampling/createMessage` request, as defined by SEP-1577, a Model Context Protocol (MCP) proposal created on 2025-09-30. It can be `"auto"`, `"required"` or `"none"`. The proposal offers these values to allow the common structured-outputs use case. The current MCP specification takes precedence over this historical design.

```typescript
interface ToolChoice {
  mode?: "auto" | "required" | "none";
}
```